**Questions to send a service owner before requesting signed-JWT access through Claude Tag**

Some services hand out access tokens in return for a signed JSON Web Token (JWT), following RFC 7523. The Claude Tag API, in beta and open to Claude Enterprise organizations only, handles these with the `oauth2_jwt_bearer` credential type. Claude Tag signs the JWT with RS256, trades it for an access token, and puts that token in the `Authorization` header. The questions below collect what the credential's `auth` object needs.

1. *Which key pair will you trust?* `private_key` is required and secret. It must be an RSA private key in PEM format, unencrypted.
2. *Where is the JWT exchanged?* That URL becomes the required `token_endpoint`. It must use HTTPS and can't have an IP address, username, query, or fragment.
3. *What do you expect in `iss` and `aud`?* The answers fill `issuer` and `audience`, both required.
4. *Do you need a `sub` claim?* If so, set the optional `subject`.
5. *Do you read scope from inside the JWT?* The optional `scope` travels only as a JWT claim. A service that looks elsewhere can issue a token with more access, or less, than requested.
6. *Is a five-minute JWT acceptable?* `jwt_lifetime_seconds`, an optional integer, is 300 unless set.
7. *Does your token response include `instance_url`?* Salesforce's does. The token then goes only to that URL's host, so the host must appear in `allowed_hosts`, the list of hosts that get the credential. Without it, no request receives the token.

One host needs no entry. Claude Tag makes the token exchange itself, rather than Claude, so `allowed_hosts` can omit the token endpoint's host.